# Argo CD questions and answers for Claude Enterprise MCP tunnels

These answers cover deploying the tunnel stack, the Kubernetes side of a Claude Enterprise MCP tunnel, through an Argo CD Application.

**Can an existing tunnel Application be edited for a new install?**
Not if its stack is still wanted. An Application that already manages a running tunnel stack replaces that stack when it is reused. Create an Application that carries the install's name, and point its destination at the namespace of the same name.

**What goes in `targetRevision` on Argo CD 3.1 or later?**
The digest of the chart that you verified, in an `oci://` source:

```yaml
source:
  repoURL: oci://us-docker.pkg.dev/anthropic-public-registry/charts/tunnel
  path: .
  targetRevision: <chart-digest>
```

A version number in that field pins nothing that you checked, because Argo CD then deploys the chart that the registry happens to serve.

**What about releases older than 3.1?**
They use a source with a `chart` field, and that kind of source takes a version only. Copy the verified chart into a registry under your control that has immutable tags, then set the exact version.

**Should the setup token's Secret be one of the Application's manifests?**
No. The setup token is an Owner-issued credential that lets the stack's setup component add a certificate authority (CA) to the tunnel through the tunnel certificate API, which is in beta. That component runs before Argo CD applies the manifests, so create the `tunnel-setup` Secret separately.

**Is any other Secret excluded?**
With the **Your own CA** option, where you create the CA and place its key in the deployment, leave `tunnel-ca` out as well. The reason differs: outside the manifests, an Argo CD prune can't delete it.